**I've run Claude API workloads for a good while, and I assumed that Claude Sonnet 5.6 would be folded into the Opus guide since both carry the 5.6 number. Is that how the upgrade docs are arranged?**

No, the matching version number doesn't mean a shared document. Claude Sonnet 5.6 has its own dedicated migration guide in the Claude Platform documentation, separate from the Claude Opus 5.6 migration guide. If your workloads are moving from a previous Claude version to Sonnet 5.6, the Claude Sonnet 5.6 migration guide is the one written for that move. A team adopting both models has two guides to read. The models that do share a guide are Claude Fable 5.2 and Claude Mythos 5.2.